**Submitting related FHIR data that must not be half-saved**

Some FHIR writes depend on each other, such as a new Patient and an Observation about that patient. For related data that has to succeed as a unit, the request needs all-or-nothing behavior: one failing entry makes the whole bundle fail, and the outcome is a single success or failure. The `fhir-developer` skill in Anthropic's Claude for Healthcare plugin assigns this job to the Bundle with `"type": "transaction"`, known as a transaction Bundle.